**Session update as the way to resume at a budget**

A session update that changes or removes the `budget` is how a Claude Managed Agents (beta) session resumes after pausing at its spend ceiling. Once the platform accepts the update, the work that the budget paused restarts automatically, and the client does not need to send anything else. If the session has workflow runs that the budget paused, each of them gets a `workflow_run.status_running` event. In the Python SDK the call is `client.beta.sessions.update`, given the session ID and either a new `budget` object or `budget=None`.